Copy that an owner has to rewrite by hand is the outcome Anthropic's outreach tooling for small businesses exists to prevent. To keep drafts sendable, each one is checked for patterns that mark text as machine-written before the owner sees any of it, using the file `reference/slop_test.md`. This mandatory review is the fourth step of outreach-composer, a skill in Anthropic's Small Business plugin.